Knowing where to aim AI tools, rather than waiting on an engineer to build something, is what will separate the marketers who win, according to a prediction from Zapier. It came from Matt Brown, Senior Manager of Influencer Marketing there, in response to a question in Anthropic's Q&A about whether Claude Cowork alters what being good at the job means.